A restaurant group names its Slack channels `store-1` through `store-9`, and there is also a `store-openings` channel. Lucía wants Claude to join new numbered channels but not that last kind, and she is unsure how to write it.

Claude Tag's channel name patterns are lowercase, like Slack channel names, with two wildcards. `*` matches any run of characters, and `?` matches exactly one.

```
store-?            one character after "store-"
inc-*              every name starting with "inc-"
*-confidential-*   any name containing "-confidential-"
```

So `store-?` matches `store-7` but not `store-openings`, while `store-*` would match both. The same syntax serves the **Blocked channel patterns** list and the **Auto-join channels** table, both on the **Advanced** tab of the **Slack** page and each workspace's page. Each holds up to 50 patterns of up to 80 characters.